**Where's the switch for the Auto model router in Claude Enterprise? Organization settings, right?**

Yes. An admin turns it on in Organization settings > Models. That setting enables Auto, the model router that picks a model and effort level for each new chat, for the unified Claude experience. Two conditions apply. The person enabling it has to be an admin, and the Claude Enterprise organization has to be eligible, which not every organization is. Auto was announced as a beta on December 14, 2026, and Anthropic directs admins to its Help Center to learn more.